A recipient who clicks the call to action in email 1 can bypass email 2 and move straight to email 3. Someone who opens email 2 without clicking its call to action can be sent a softer re-ask, labeled email 2b, in place of email 3. Both are sample paths that depend on how a person engages. The email-sequence skill in the Marketing plugin of Anthropic's knowledge-work-plugins repository calls them branching conditions.